**I was about to write regexes for our hostnames in Claude Code's `autoMode.environment`. Which regex flavor does it expect?**

None, because the entries aren't regex. They aren't tool patterns like `Bash(git push *)` either. Each string in `autoMode.environment` is prose, and the classifier that reviews tool calls in auto mode reads it as a natural-language rule. Describe your infrastructure as you would to an engineer who just joined the team:

```json
{
  "autoMode": {
    "environment": [
      "$defaults",
      "Source control: github.example.com/acme-corp and all repos under it",
      "Key internal services: Jenkins at ci.example.com, Artifactory at artifacts.example.com"
    ]
  }
}
```

The phrase "and all repos under it" shows the style: ordinary words define the scope.